**What arguments does the MCP Inspector's Load test button send?**

I'm new to this. I found my tool on the Tools screen of the MCP Inspector web client, but I can't tell what input a load test uses. Also, can every call get a different value?

The **Load test** button is right beside **Execute Tool**, and it uses the same form. Every call in the run sends whatever arguments are in the tool's form at that point, so fill the form in before you start. For varying input, put a placeholder such as `{{seq}}` inside a value, and the Inspector fills it in separately for each call. A message field containing `load {{seq}}`, for example, gives each call a distinct value.